**Our audit table sorts Claude Managed Agents events by `processed_at`, which I took to be the moment I sent the event. Is that what it records?**

No, it records when the event finished processing. Every persisted event in a Managed Agents session carries three fields: `id`, `type`, and `processed_at`, an ISO 8601 timestamp set at the end of processing. For an event you send, the value is `null` for as long as the event is queued behind earlier ones, so your table needs a nullable column. Three sent types never show that gap: `user.define_outcome`, `user.custom_tool_result` and `user.tool_result` are processed on receipt and come back with `processed_at` already populated.